# Worked example: reviewing a change to an existing environment

A developer using the Claude platform's beta Environments API is preparing to revise an environment that uses `limited` networking. Two calls share one path:

```
GET  /v1/environments/{environment_id}
POST /v1/environments/{environment_id}
```

The first retrieves the environment by ID, and the second updates its configuration. Before sending the update, the developer reviews the plan against the API's rules.

**The type.** The first draft sets `config.type` to a value other than the environment's stored type. An environment's type cannot change after creation, and a mismatch produces HTTP status 400 with `invalid_config_type_change`. The developer drops that part of the plan.

**The packages.** `BetaPackagesParams` is the object for specifying available packages and, optionally, their versions; its counterpart `BetaPackages` describes the packages and versions available in the environment. The developer wants one `pip` package at a fixed release and writes it with pip's own version semantics, in the form `package==1.0.0`. A second package is left unversioned, which means the latest version is installed.

**Existence.** The API places responsibility for validating the package and version on the caller, so the developer confirms that both packages and the pinned version exist.

**Networking.** Because the environment's networking is `limited`, specifying packages requires `networking.allow_package_managers` to be `true`. The developer makes sure that it is before going ahead.